To keep Claude Code from watching an artifact for comments, and to keep its `Artifact` tool from reading and answering those comments, set the environment variable `CLAUDE_CODE_ARTIFACT_COMMENTS` to `0`. The switch needs Claude Code v2.1.221 or later. It changes nothing in a session where artifacts are turned off by `CLAUDE_CODE_DISABLE_NONESSENTIAL_TRAFFIC`. In a `settings.json` file the entry looks like this:

```json
{
  "env": {
    "CLAUDE_CODE_ARTIFACT_COMMENTS": "0"
  }
}
```